**What actually goes into the Docker image for a hosted Claude Agent SDK agent? It's a Python agent, so why is Node in there?**

Node is needed for the Claude Code CLI, which the Claude Agent SDK drives under the hood. In the Claude Cookbook recipe "Hosting your agent" (published May 22, 2026), the research agent's image begins with `python:3.11-slim`, adds Node.js 20 from NodeSource, and then installs the CLI globally at a pinned version. These are the two relevant commands from the install step:

```bash
curl -fsSL https://deb.nodesource.com/setup_20.x | bash -
npm install -g @anthropic-ai/claude-code@2.1.140
```

Between them, the step runs `apt-get install -y --no-install-recommends nodejs`. A Python base image alone is therefore only the start: the finished image holds Python 3.11, Node.js 20 and Claude Code 2.1.140.